**Q: Admin here. What happens to built-in browser data in Claude Desktop on third-party (3P) when I switch the browser off, or when a user signs out? Our people sign in with AWS SSO.**

Turning off the built-in browser makes the app delete the saved tabs of Code sessions and the visited addresses, which versions 20.3155.0 and later keep encrypted on the device.

Sign-out removes more in your setup. When a user signs out of Claude Desktop and the app can't tell from the sign-in who the user is, as with AWS SSO or an API key, it deletes the saved tabs and addresses, and also the sign-ins and cookies from the **Browser** pane.